**Four ways to keep a Claude conversation from growing too large**

Long conversations accumulate old material, and the Claude API offers both summarizing and clearing as remedies. The options differ in what triggers them and in what they leave behind.

*Threshold compaction* needs no trigger from the application. Once a conversation reaches a token threshold, the API summarizes the older context inside the request.

*On-demand compaction*, a Messages API feature, waits for the application to ask. Claude then writes a summary, which replaces the earlier messages. It has three companions. Background compaction runs the compaction request while the conversation carries on with its full history, and the summary is swapped in on arrival. Keep-tail compaction summarizes only the older turns and places the last few turns, word for word, after the summary. The tool runner compaction helper is a method on the SDK tool runner that sends the compaction request for you after the current turn and its tool calls have finished.

*Context editing*, also in the Messages API, removes selected content from the history as it grows. Old tool results and old thinking blocks are typical targets.

The fourth option is measurement. *Token counting* reports how many tokens a message contains before it is sent to Claude, which gives an application a number to consult when deciding whether to ask for a summary.

One interaction matters for models with preserved thinking, where earlier thinking blocks are used only if the current model can read them and nothing ahead of them has changed. On those models, thinking blocks in the turns kept after on-demand compaction can stay valid, subject to stated conditions.